The cron schedule of a scheduled deployment, the Claude Managed Agents (beta) feature that starts agent sessions on a recurring cadence, matches wall-clock time literally. Daylight saving time therefore does not shift the local hour at which a run fires. Take the expression `"0 20 * * *"` with the timezone `America/New_York`: it fires at 8:00 PM local time while EST is in effect, and it fires at 8:00 PM local time while EDT is in effect.